A paid-media specialist at a travel agency opens several reports for the same month and finds that each one credits a different channel for the bookings. Her client wants to know why the numbers disagree.

The skill for this is `ga4-attribution-comparison`, part of the Google Analytics Skills – Automations.app plugin in the Claude marketplace. It explains the differences among four views: event attribution in Google Analytics 4 (GA4), session acquisition, first-touch acquisition and Ads reporting. With that explanation she can account for how credit is assigned in each report.

One limit shapes how she uses it. The skill is meant to reconcile credit, not to equate platform conversions. She should present the result as an account of why the views differ, without treating conversions on one platform as the same thing as conversions on another.